**How do I justify pre-warming to my lead?**

*I'd like to pre-warm our Claude API prompt cache. What should the proposal contain?*

Two things: evidence that someone sees the wait, and the price. Pre-warming exists for one request, the first after a quiet spell. If a person is sitting there watching that request load, it is a reasonable candidate. If nobody observes it, skip pre-warming. It is also billed, so a proposal that shows only the speedup is incomplete. Put the cost right next to the seconds saved on that first request, and let your lead weigh the two together.